**Q: Claude Sonnet 5.6 at `medium` missed a few things in my tests. Straight to `max`?**

Try `high` and `xhigh` first. On Claude Sonnet 5.6, `max` can use many more tokens for no gain. The model, positioned as the best combination of speed and intelligence, supports all five levels of the effort parameter, which controls how many tokens it spends: `low`, `medium`, `high`, `xhigh` and `max`. You began in the right place, since `medium` is the default and the recommended start. Set it explicitly with `output_config.effort` in the Messages API, then test other levels on your own tasks. In the other direction, `low` uses fewer tokens, but Sonnet 5.6 checks its work less at that level.